**Q: I started `claude remote-control` and the `Spawn mode` line says `saved for this folder`. I didn't pass any flags. What's going on?**

Claude Code's Remote Control server, the process that lets you reach local sessions from claude.ai/code or the Claude mobile app, remembers a spawn mode per project. The words `saved for this folder` on the `Spawn mode` startup line mean the server is using a mode saved earlier for this project, taken from a choice you made in your own terminal.

When you want another mode for a single run, pass `--spawn <mode>`. For example, this run uses `worktree`:

```bash
claude remote-control --spawn worktree
```

The flag applies to that one run. If you press `w` to switch modes while the server runs, though, Claude Code saves the mode you switched to.